**Q: What should a good A-2201 answer look like in the Agent SDK workshop's account-intelligence breakout?**

With the starting `SYSTEM_PROMPT` in `config.py`, which tells the agent to review interaction history, check the sales playbooks and interpret the data, the agent typically rates A-2201 (Pelledryn Data Sciences) "At-risk (despite strong usage)". The typical answer in Anthropic's Agent SDK workshop (anthropics/agent-sdk-workshop) has four parts: HEALTH, SIGNALS, RISKS and RECOMMENDED PLAY. The signals credit the 40% quarter-over-quarter usage growth, 88% seat utilization and positive December quarterly business review, then warn that executive sponsor David Oyelaran is leaving with no replacement named. The risks part treats that departure as the main risk, citing the churn-signals playbook, which ranks it as the #1 leading indicator of churn.